**Allow network egress**, at **Organization settings > Capabilities**, is affected when a Claude Enterprise organization applies the unified HIPAA configuration, the setting for handling PHI under a BAA with Anthropic. Network egress turns off unless an Owner accepted its terms and that acceptance is on record. If it stayed on, review the rows under it, then turn it off or change the rows that are no longer wanted. Sessions in personal environments use those rows, and so does code execution in chat and Cowork.